String comparisons around a stopped Claude batch need the single-l spellings. The batch object reports `processing_status` `"canceling"`, and each canceled request appears among the batch's results with type `"canceled"`, so a check against `"cancelling"` would not match. The `"canceling"` status is on the batch returned by `client.messages.batches.cancel()`, the TypeScript SDK call for canceling a batch in the Message Batches API. In this example, `client` is the SDK client and `messageBatch` is the created batch.

```typescript
const batch = await client.messages.batches.cancel(messageBatch.id);
if (batch.processing_status === "canceling") {
  console.log(`Canceling ${batch.id}`);
}
```